# Design note: an inventory job across linked organizations

**Goal.** A parent organization wants a nightly inventory of the plugin marketplaces, the containers that Plugins live in, in each of its child organizations. The job uses the Claude API endpoint `GET /v1/organizations/plugin_marketplaces`, which returns an organization's own marketplaces together with its members' personal ones, ordered newest first.

**Key.** The job needs a key created for all of the parent's linked organizations, with either `read:org_audit` (an Admin API key scope) or `read:compliance_org_data` (a Compliance Access Key scope, accepted only while the Compliance API is enabled). No other key can do this work: it may name only its own organization in `organization_id`, and naming a different one produces a 404.

**Targeting.** Each request sets `organization_id` to one child, written as its UUID or its `org_`-prefixed ID. If the chosen key has no organization of its own, the parameter is mandatory on every request.

**Error handling.** A 400 is returned when the configured ID is in neither accepted form, so the job reports it as a configuration bug. A 404 is returned when the organization is not a child of the key's parent, or when the Plugins API is not available there. The second case covers Claude Platform (Claude Console) organizations and organizations with HIPAA readiness enabled, because the API serves Claude Enterprise organizations only.

**Throughput.** The rate limit of 300 requests per minute applies to the organization in which the key was created, or to the parent when the key has none. Reading many children with one key therefore spends a single allowance, and every other Plugins API `GET` or validation request counted for that organization shares it. The job throttles itself below 300 to leave room for those callers.